**Q: How do I test that our proxy accepts the header from `customHeadersHelper`?**

Run `/login` in Claude Code on a developer machine, then send a prompt. Claude Code sends the extra header both when it signs in and when it calls a model, so those two steps show whether the proxy in front of the Claude apps gateway accepts it. If the proxy rejects a request, check two things. First, check the paths the proxy must allow without the header: `/device`, `/device/deny`, `/oauth/callback`, `/v1/metrics`, `/v1/logs`, and `/v1/traces`. Second, check whether the script that prints the header failed. The machine must run Claude Code v2.1.341 or later for `customHeadersHelper`.